**Q: I give Claude Haiku 5.5 five tools, but at one step of my workflow it has to be the weather one. Must I remove the other four?**

You can name the tool instead. Claude Haiku 5.5 (`claude-haiku-5-5`) accepts forced tool calls, so the `tool_choice` parameter of the Messages API can point at a single definition:

```json
{
  "tool_choice": { "type": "tool", "name": "get_weather" }
}
```

This value forces a call to `get_weather`. The `any` type is looser: it forces a call to one of the provided tools without naming which.

Mind the model if you reuse this code. Claude Opus 5.6 and 5.5, Sonnet 5.6 and 5.5, Fable 5.2 and 5.1, and Mythos 5.2 and 5.1 return a 400 error for forced calls. Manual extended thinking also rules out forcing on any model.